Lab technicians paste links to test reference pages into a diagnostics company's result-summary tool, and a homemade scraper downloads them. The developer would like Claude to retrieve the pages itself. These requests carry patient results, and the company holds a zero data retention (ZDR) arrangement and a Business Associate Agreement (BAA) with Anthropic.

The Claude API web fetch tool is the obvious candidate, but it can't take this traffic. Anthropic's feature eligibility tables mark web fetch "Yes" for ZDR and "No" for HIPAA, and the HIPAA Implementation Guide (https://trust.anthropic.com/resources) marks it as not covered. Protected health information (PHI) must not be sent through it.

A trial call would be misleading, because a ZDR arrangement doesn't block web fetch and the request can succeed. The ZDR rating concerns retention eligibility; coverage under the BAA is a separate question that the guide answers.